`actor.app_name` is the Open Cybersecurity Schema Framework (OCSF) 1.6.0 attribute that takes the value of `actor.service` from an Anthropic Compliance API Security posture activity. The rule applies only when the activity's `actor.type` is `system_actor`; it does not apply to a `user_actor`. Mind the version if you validate against a later schema, because OCSF 1.9.0 deprecates `actor.app_name` in favor of `actor.application`.